**Auto mode and the restart after enabling Bash sandboxing**

Auto mode is a Claude Code permission mode in which a classifier reviews Claude's actions. If you use it, there is an extra step when you turn on Bash sandboxing, the feature that limits where shell commands can write and connect: restart Claude Code. After that restart, Claude can list the websites and servers that a command needs.